Sofia, a designer who dabbles in scripting on her Mac, asks Cowork to operate her text editor and change her `~/.vimrc` settings file. The edit is not made, and she suspects a bug.

It is deliberate. Computer use is the Cowork capability in Claude Desktop that works in apps on the computer. Version v2.26454.0 (2026-10-06) changed it on macOS to no longer edit or save hidden files and folders in the home folder, such as `~/.vimrc` or `~/.aws`.

Version v2.31226.0 (2026-10-08) went further on macOS: computer use no longer saved into hidden folders, no longer typed into an app that was not responding, and no longer reported text as typed when nothing was. Sofia can edit the hidden file herself, and when she has computer use save a document, she should name a folder that is not hidden.